Dragging from one spot on a web page to another in a single call, with the press, the movement and the release together, needs a starting point and an ending point. In the beta Messages endpoint of the Claude API, these go in the fields `from` and `target`, and each has to be a `BetaBrowserCoordinateTarget` (viewport pixels) rather than a reference to a page element. The browser toolset action that does this is `left_click_drag`, and its input type is `BetaBrowserLeftClickDragInput`.

```json
{
  "from": { "type": "coordinate", "x": 50, "y": 200 },
  "target": { "type": "coordinate", "x": 50, "y": 600 }
}
```